**Questions and Answers About Connecting Tana to Claude**

*How does Tana present itself in the Claude marketplace?*
Its listing on claude.com opens with the line "Your meetings, decisions, and docs as Claude context." The listing goes on to claim that Tana converts meetings into two things, shipped work and structured knowledge.

*Is the connection limited to reading from Tana?*
No. A user with Tana connected can also send new items from Claude to the team's knowledge graph, the linked body of knowledge the team keeps in Tana. The listing states that this happens "without leaving Claude."

*What does Tana say happens to the knowledge afterwards?*
By the listing's account, all of it remains connected and searchable, and it is ready for whichever conversation comes next, human or AI.

*Which listed tools concern types, spaces and sharing?*
Two names refer to types: `getTypes` and `manageTypes`. Spaces are covered by `manageSpace`, while `manageAccess` and `getShareLink` are the names that relate to access and sharing.

*Does the Tana listing include anything for proposals?*
Yes, it has a pair of tools, `listProposals` and `approveProposals`.

*Are there tools for creating agents or skills?*
The listing includes one for each. The agent tool is `createAgent`, and the skill tool is `createSkill`.

*How does a user begin?*
The Tana page in the marketplace has an "Add to Claude" link, which opens in a new tab.